The token request in Enterprise Managed Auth, the Claude Team and Enterprise feature that connects users to an MCP connector without OAuth consent, is a form-encoded `POST` from Claude to your token endpoint. Claude doesn't follow redirects on it. The `assertion` parameter carries the identity assertion, a signed JWT. Client authentication is omitted from this example:

```http
POST /token HTTP/1.1
Host: auth.example.com
Content-Type: application/x-www-form-urlencoded

grant_type=urn:ietf:params:oauth:grant-type:jwt-bearer
&assertion=eyJhbGciOi...
&client_id=your-registered-client-id
&scope=read%20write
&resource=https://mcp.example.com
```